`"default"` is one of the two kinds of value that `fallbacks` (`Fallbacks` in C# and Go) accepts in server-side fallback, the beta feature that retries requests refused by Claude Opus 5.6. With this value, the category of the refusal determines which model handles the retry. Some categories may have no default model, and in that case the refusal stands. The feature needs the `server-side-fallback-2026-07-01` beta header and a supported platform. The other kind of value is an explicit list of permitted models.